An infrastructure engineer works with a model that has a 1M-token context window. He has been editing configuration files in Claude Code for many turns, and the weather icon above his prompt is still a sun. He asks himself whether the add-on has stopped counting.

The add-on is Token Weather, a Claude Code mod from the anthropics/claude-code-playground repository. It maps the share of the context window in use to a forecast, and ☀ Clear covers anything under 25%. ☁ Cloudy begins at 25%. The mod's README says that on a 1M-token window ordinary work stays at ☀ for a long time, and adds, "That's accurate."

To see growth anyway, he can look at the token count, the amount that the last turn added, and the chart, whose bars are relative to the fullest turn shown.